# The moving parts of Linked billing and where each one lives

A useful way to understand Linked billing is to sort its pieces by the organization that holds them. The feature lets customers pay for a product's Claude API usage themselves, and two Claude organizations take part: the developer's and the customer's.

The entry point is an OAuth app, which the developer registers for the product, because Linked billing is a feature of Claude Platform OAuth. A customer links their organization to that app once, and the developer then chooses the payer on each request.

Two more pieces sit in the developer's organization. A user profile is a record that stands for one customer. The operator service account is a non-human account under which the back end sends customers' requests, and billing a linked customer is reserved to it.

The connection belongs to the other side. Linking creates it, it joins the customer's Claude organization to the matching user profile, and the customer's organization owns it.

A customer's own OAuth access token bridges the two. For billing it is treated as the operator service account, with a narrower scope: a request made with the token of a customer called Acme can bill Acme and nobody else. A developer who prefers one credential per customer can use these tokens that way.

All of this is prerelease. Claude Platform OAuth is a Beta Service, provided under the developer's agreement with Anthropic (the Commercial Terms of Service, for example) and the Service Specific Terms. Endpoints, parameters and behavior may change during the beta, and production use might not be appropriate.